**New to this: what does Boris Cherny mean by a "dynamic workflow," and how do you start one?**

As Boris Cherny described it in the Ramp episode of Office Hours, a dynamic workflow is Claude orchestrating a bunch of subagents on a task. Those agents may be executed in parallel or serially, and more rounds of adversarial verification may be added, depending on what the task seems to need. Starting one is simple in his telling: you tell Claude to "use a workflow," and Fable, the model he was discussing, does it. Cherny, who created Claude Code at Anthropic, called dynamic workflows a new form of test time compute.